**Q: I'm building on the Zoom Video SDK for Windows, and I figured the video helper would let me turn off another participant's camera. Can it?**

It can't. `IZoomVideoSDKVideoHelper`, which you get from `getVideoHelper()` on the `IZoomVideoSDK` object, controls only the local user's own camera. The Windows API reference in the Zoom plugin of Anthropic's knowledge-work-plugins repository states it this way: "Controls YOUR camera. Does NOT control remote users' video."

On that helper, `startVideo()` turns your camera on and `stopVideo()` turns it off. Both return a `ZoomVideoSDKErrors` value.

```cpp
IZoomVideoSDKVideoHelper* video = sdk->getVideoHelper();
ZoomVideoSDKErrors err = video->startVideo();  // your camera on
err = video->stopVideo();                      // your camera off
```